Model support for async tools on the Messages API begins with Claude Opus 4.8 and covers newer models. The feature lets an application answer a slow custom tool call with `status: "running"` and send the outcome later. The supported IDs, by family:

- Opus: `claude-opus-5-6`, `claude-opus-5-5`, `claude-opus-5`, `claude-opus-4-8`
- Sonnet: `claude-sonnet-5-6`, `claude-sonnet-5-5`, `claude-sonnet-5`
- Haiku: `claude-haiku-5-5`
- Fable: `claude-fable-5-2`, `claude-fable-5-1`, `claude-fable-5`
- Mythos: `claude-mythos-5-2`, `claude-mythos-5-1`, `claude-mythos-5`

No beta header of its own is needed for the feature. Older models answer async elements in a request with a 400 error.